**Seeing the command behind a rejection**

A rejected tool call in Claude Code telemetry shows `decision` as `"reject"` on the `claude_code.tool_decision` OpenTelemetry event. To see the command that was refused, set `OTEL_LOG_TOOL_DETAILS=1` and read the JSON string in `tool_parameters`. That string follows the layout used by the tool result event but lacks post-execution fields, `git_commit_id` among them. Take care when comparing it with `tool_result` for calls that were accepted: a permission decision that rewrites the tool input through `updatedInput` can leave the two events with different values.